`x-mcp-header` is an annotation that a property in an event type's `inputSchema` MAY carry in the Model Context Protocol (MCP) Events extension, following SEP-3415 (created 2026-10-05, for protocol revision `2026-07-28` and later). The `inputSchema` is the JSON Schema for subscription arguments, and annotating one of its properties mirrors that argument into an HTTP header. MCP tools allow the same annotation on their input properties.